An Admin API key will not authorize a script that removes service accounts from workspaces through the Claude API. The script has to present an OAuth access token whose scope is `org:admin`, which comes from running `ant auth login --scope org:admin` or from a workload identity federation rule. That requirement belongs to the beta organization endpoint reached at `DELETE /v1/organizations/workspaces/{workspace_id}/service_accounts/{service_account_id}`, whose name is Delete Service Account Workspace Member.